**Questions and Answers on Using the CrowdStrike Falcon Fusion Plugin**

*What does a user have to provide?*
The user describes, in natural language, the Falcon Fusion workflow to build. The plugin's Claude marketplace listing illustrates this with a request for a workflow triggered by a Falcon Next-Gen SIEM detection. That workflow hydrates the detection, meaning that it runs an event query to get the detection's full details. Any user, host, domain, URL, file indicator or IP indicator found is enriched in parallel through HTTP calls to VirusTotal or DomainTools. An LLM completion action summarizes the enrichment across all the threat intelligence providers, and an email formatted in HTML goes out at the end.

*What does Claude do with the description?*
According to the listing, Claude finds the right platform actions in the action catalog and resolves their IDs and parameters. It writes the YAML with correct trigger configuration and CEL expressions, validates it, imports it to the user's CID (the import destination), and releases it for execution.

*When are mistakes caught?*
The listing says YAML validation happens locally, ahead of import, so errors that would otherwise show up only at deploy time are caught earlier. Each action also receives a version constraint.

*Can a workflow query events, repeat steps or branch?*
Yes. The plugin handles schemaless event queries using CQL/FQL as well as loop and conditional patterns. For threat hunting enrichment, it supports Falcon Next-Gen SIEM lookup files through CQL match() queries.

*Are finished workflows available to study?*
The plugin contains 25 example workflows from CrowdStrike's Content Library as reference implementations, and the listing calls them production-grade.